Money is tight at a small foundation whose agent sorts hundreds of grant applications by theme. The volunteer developer wants to know how the last batch was divided up, but she hesitates to spend anything on asking the agent.

She doesn't have to. The batch ran as a dynamic workflow in Claude Managed Agents (beta), where the agent writes a workflow whose run has phases and hands work to threads (separate, context-isolated conversations). Three things can be read without a paid turn:

1. The run's phases, from `workflow_run.created`.
2. Each thread's first input, an `agent.thread_message_received` event on that thread's own stream.
3. The `system` on the thread's `agent`, for agents the workflow defined.

Side by side, they reveal how the work was split and what each thread was first told. Getting the workflow text itself means asking the agent, and that is a paid turn.